**Checking whether Claude is available in a country**

Someone who wants to know whether Claude can be used from a particular country needs to look that country up on a defined list, because access is stated location by location. A person in Kenya, Japan or Peru, for example, will find their country named. Anthropic publishes this list of supported locations in the Claude Help Center, under the title "Where can I access Claude?".